**How an organization's input-token limit usually treats cache reads in the Claude API**

For current Claude models, cache reads usually do not count toward an organization's input-token rate limit. The reason lies in the limiter type that the organization's limit usually has on those models, one that leaves cache reads out of the count. Among the values of `WorkspaceRateLimitType`, the Claude API's rate limiter type, it appears as `input_tokens_per_minute_cache_aware`.